**MCP tasks on Bedrock, Vertex, Foundry and LLM gateways**

Terminal sessions of Claude Code that don't fetch feature flags can use MCP tasks, meaning tool calls that an MCP server runs as tasks. Version 2.1.319, dated November 6, 2026, made this work on Bedrock, Vertex and Foundry, behind LLM gateways, and when `DISABLE_TELEMETRY` is set. A user who doesn't want MCP tasks can switch them off by giving the environment variable `CLAUDE_CODE_DISABLE_MCP_TASKS` the value `1`.